**Q: Claude's review of my PR timed out. Do I need to push a dummy commit to get it going again?**

No. Open the **Claude Code Review** check run on the pull request and click **Re-run**. It runs Code Review again after a review fails or times out, and also after a push where Code Review kept the earlier result instead of starting a new review. **Re-run** works only on pull requests from a branch in the same repository, so for a pull request from a fork, comment `@claude review` instead.

Check the summary before acting, because a review whose session was interrupted is retried once automatically. The check run's summary says when that retry is happening.